To log what kind of failure hit a request in a Claude API Message Batch, a Ruby program first checks that the result's type is `:errored`. The kind of error then sits inside a nested object, one `error` within another. In the Ruby SDK the full path is `result.error.error.type`, with `error` written twice.

```ruby
result = entry.result # entry yielded by results_streaming
case result.type
when :errored
  warn result.error.error.type
end
```